# Worked example: following one background subagent across a reconnect

A host built on TypeScript Agent SDK v0.3.293 tracks background work with `background_tasks_changed` system messages, whose `tasks` array lists what is live. The messages below are trimmed to the relevant fields.

**The connection drops and returns.** The host calls `reinitialize()`, which sends a repeated `initialize` control request to the running session. After the response, Claude Code sends a snapshot:

```json
{"subtype": "background_tasks_changed", "tasks": [
  {"task_id": "a5c2e8f41b09d7a36", "task_type": "local_agent",
   "subagent_type": "general-purpose", "description": "Review open TODOs"}
]}
```

The host now knows what is running and doesn't have to wait for another change. Had nothing been live, the snapshot would still have come, with an empty array. Before Agent SDK v0.3.239, Claude Code sent no snapshot after a repeated `initialize`.

**Reading the entry.** `task_id`, `task_type` and `description` appear on every entry, while `run_id`, `subagent_type`, `parent_task_id` and `ambient` are optional. `subagent_type` needs v0.3.293 or later and applies to `"local_agent"` entries. A custom subagent's name would appear there in place of `general-purpose`.

**The subagent finishes.**

```json
{"subtype": "task_updated", "task_id": "a5c2e8f41b09d7a36", "patch": {"status": "completed"}}
{"subtype": "task_notification", "task_id": "a5c2e8f41b09d7a36", "status": "completed"}
{"subtype": "background_tasks_changed", "tasks": []}
```

The third message is guaranteed to follow the other two: an ending task's `task_updated` and `task_notification` both precede the message that removes it from the list. Beyond that rule, the position of `background_tasks_changed` relative to per-task events is unspecified. The message type itself requires Claude Code v2.1.203 or later.